Step 3 of the portfolio-rebalance-review skill, in Anthropic's Claude for Financial Advisors plugin, outputs a mapping table laid out as current holding → model position → fit. The fit for each holding is one of three values: matched, close substitute or orphan. An orphan is a holding with no counterpart in the model portfolio. Its model-position cell reads "— none in model", and the skill tells Claude never to fill that cell with a substitute it picked.